A paid media lead at a software firm would like suggestions for improving her ad accounts waiting for her every Monday. She is uneasy about anything running unattended that could alter a bid or switch off a campaign while she sleeps.

The Windsor.ai for Social Ads plugin for Claude has a command that suggests and does not act:

```
/optimization-review
```

It performs a read-only review of every connected ad account and ends in a numbered list of proposed changes. Windsor.ai's listing describes it as "safe to run as a scheduled task because it never applies anything". The safety claim rests on that read-only design: the output is a set of proposals, and the accounts stay as they were. She can schedule the command, read the numbered list on Monday and decide which proposals to act on.